API keys and similar values that users enter into a Claude Desktop desktop extension (a packaged local Model Context Protocol server) can be encrypted automatically. Claude Desktop relies on the secure storage of the operating system: Credential Manager on Windows, Keychain on macOS, and on Linux the keychain manager of the distro. A developer turns this on for a configuration field by marking it in the extension's manifest.json:

```
"sensitive": true
```